Two requests landed on an administrator's desk at a university research office. Finance wants a single view of every cap placed on Claude spending, and the monitoring team wants to check that the place configured to receive telemetry is set up properly. He has been keeping the caps in a text file.

Both jobs are within reach of the Anthropic CLI (`ant`). Version 1.38.0, released on 2026-09-30, added a list spend limits endpoint, which replaces his text file. Version 1.41.0, released on 2026-10-14, added the `organization_type_not_supported` error to spend limit lists, so his script should handle that error when it requests the list. The same 1.41.0 release added telemetry destinations to the Admin API, together with a telemetry destination test endpoint for the monitoring team's check. Version 1.41.0 or later includes all of these.